Two people share the setup work at a news-archive startup: one administers the Kubernetes cluster, and the other owns the application's namespace. They want to split the checklist for `cma-sandboxes`, Anthropic's Helm chart that runs one Claude Managed Agents (beta) sandbox per session, before anyone runs the install.

The cluster administrator provides three things:

* the Agent Sandbox controller, or on Google Kubernetes Engine (GKE) the Agent Sandbox add-on
* nodes that run gVisor
* a network plugin that enforces NetworkPolicy

The namespace owner provides another three:

* Restricted Pod Security Standard labels
* a Secret containing the environment ID and the environment key
* the TLS certificate for the dispatcher, the component that polls for work and starts pods

All six must be in place first. A GKE cluster additionally needs a supported version and a maintenance exclusion that blocks minor version upgrades.